**Q: If I reword one line of my system instructions, how much of my Claude prompt cache do I lose? I use several breakpoints.**

You lose the instructions segment and everything that follows it. In Claude prompt caching, a change at any breakpoint invalidates that segment and all later content, while segments cached earlier in the prompt stay valid. Suppose the Messages API request has `cache_control` on the last tool, on the instructions, on a block of retrieved documents and on the final user message, in that order. Rewording the instructions keeps the tools segment usable and invalidates the instructions, documents and conversation segments.

On models with preserved thinking, editing earlier content carries another risk: the request can get a 400 error when it sends thinking blocks back. During a conversation on those models, send the change in a new message.